**`mcp_server_id` in `admin_connector_request_resolved`**

`mcp_server_id`, on an `admin_connector_request_resolved` event in the Compliance API's Activity Feed, identifies the directory connector that the member request was for. It isn't a connector's `id`, which is the value `{connector_id}` takes in the beta Connectors API for Claude Enterprise. When the decision was made in claude.ai, the field can hold an older identifier.